**When to decide on skipping a progress update**

Timing matters when you add progress updates, interim output from slow calls, to the reference Python async tool loop for the Claude Messages API. A skip decision made during a hold, when Claude's `wait` call is deliberately left unanswered, sees old data: Claude's response hasn't been saved, so the loop's record of the last message's results predates it. That record is the dictionary `last_results`, keyed by `tool_use` id. Make the decision after the step that saves the response, `add_response`.